One key, two outcomes: a developer at a furniture manufacturer finds that some calls to Claude Platform's Compliance API succeed while a newly added call is turned away, and she starts guessing at permissions. Guessing is unnecessary, because the error body spells out the gap. When a key lacks the needed scope (a named permission that the key carries), the Compliance API returns a `permission_error` listing the scopes held and the scopes needed:

```json
{
  "error": {
    "type": "permission_error",
    "message": "Missing required scopes. Got: ['read:compliance_activities'] Needed one of: ['read:compliance_user_data', 'read:org_audit']"
  }
}
```

Here the key holds `read:compliance_activities`, and either of the two scopes after "Needed one of" would do. She creates a key that carries a missing scope and resends. Her code matches on the status and `error.type`, since the message might be reworded.